When the Claude Messages API returns `` `tool_result` blocks must come before other content `` and the other content is in the same `user` message as the late result, the fix is a reordering. Move that message's `tool_result` blocks so that they come ahead of the text, image or other block. This case belongs to async tools, in which a late result is a `tool_result` that arrives after an earlier result for the same call.